**Q: I extract invoice fields with Claude by writing "reply in JSON only" in the prompt, then mapping the result to my Invoice type by hand. Is there a proper way?**

Yes, in two layers. Structured outputs is the Claude Platform feature for this: you supply a JSON schema, and Claude's response follows it. The shape then comes from the schema you give.

Since you already have an Invoice type, look at the typed structured output helpers, SDK helpers for the Messages API. They build the JSON schema from a type in your code, then parse Claude's response into that same type. That removes both manual jobs, writing the schema and mapping the result.